A server owner gets a fix request assigned directly to him and wonders what path an alert travels before landing in someone's queue when the work is automated. On Kai's autonomous defense platform, which uses Claude as its analysis layer, the Kai case study on claude.com describes the steps in order.

First, the platform autonomously pulls from scanners, logs, asset inventories, and threat feeds. Multiple investigative agents then correlate that data, separating true exposures from noise. Next, Kai scores severity in the context of the environment, assessing network reachability, vulnerability chaining, and real-world exploitability so the issues that matter surface first. Finally, validated exposures get remediation plans routed to the responsible owner, with ticketing and verification built into the pipeline.